"Which tool did it lean on, and what was mounted when it ran?" A developer at a genealogy service is debugging a family-history research agent and has been scrolling through event logs dumped to a terminal.

The session viewer in the Claude Console answers both questions. It was redesigned on August 19, 2026 with three parts: a timeline minimap, a transcript grouped by model request, and an Inspector panel. The Inspector showed session details and cost, raw events, per-tool statistics, mounted resources, and per-thread activity.

For this bug, the developer opens the session in the Console and checks the per-tool statistics in the Inspector, then the list of mounted resources. The grouped transcript shows what belonged to each model request, and the raw events are in the same panel when the exact record is needed.